Kenji runs many Zoom meeting listeners for a call analytics startup and worries that after a network outage they will all reconnect at the same instant. The RTMS (Real-Time Media Streams) bot example in the Zoom plugin, in Anthropic's knowledge-work-plugins repository, offers three alternatives to its default doubling delay. Jittered backoff fits his case, because it adds a random 0–1000 ms to avoid a thundering herd, where many clients retry together.

```javascript
const baseDelay = config.reconnect_base_delay_ms * Math.pow(2, reconnectionAttempt - 1);
const jitter = Math.random() * 1000;  // Random 0-1000ms
const delay = baseDelay + jitter;
```

Capped exponential backoff keeps the wait from passing 30 seconds:

```javascript
const delay = Math.min(
    config.reconnect_base_delay_ms * Math.pow(2, reconnectionAttempt - 1),
    30000  // Cap at 30s
);
```

Linear backoff grows the wait by one base delay per attempt:

```javascript
const delay = config.reconnect_base_delay_ms * reconnectionAttempt;
```